**Decision guide: does your organization type have this Admin API endpoint?**

Every Admin API path begins with `https://api.anthropic.com/v1/organizations/`, so the URL will not tell you whether an endpoint is open to you. Availability depends on the organization type. Claude Console (Claude Platform) organizations and Claude Enterprise (claude.ai) organizations hold different Admin API keys and get different portions of the API. Identify which type you administer, then find your need below.

**You want to work with workspaces, API keys or rate limits.** These endpoints serve Claude Console organizations. They are not available to Claude Enterprise.

**You want to work with plugins, project tags, Claude Tag or spend limits.** Only Claude Enterprise has them. Project tags and Claude Tag are in beta, and Claude Console gets none of the four.

**You want Claude Academy enrollments.** This requires Claude Enterprise, with one further condition: an Enterprise organization that has HIPAA readiness enabled cannot use these endpoints.

**You want the IP allowlist.** Either organization type can call it, and it is in beta for both.

**You want usage and cost reports.** The Usage and Cost Analytics API provides them to both types. A Claude Enterprise organization has a second route, the Claude Enterprise Analytics API. A reporting tool meant to run against both kinds of organization should therefore be built on the Usage and Cost Analytics API, since that is the option they have in common.

Spend limits and rate limits sound alike, yet they fall on opposite sides of the split: spend limit endpoints are for Claude Enterprise, and rate limit endpoints are for Claude Console.